Ask Analytics is a connector listed on the Claude marketplace. It links Claude to the analytics library of Rystad Energy, and once it is added, Claude can search that library. The connector's stated purpose is to bring Rystad's latest research, insights and data commentary into Claude, where a user can ask about them.